# Note to a new teammate: reading debug output from the Anthropic TypeScript SDK

Welcome aboard. You'll soon turn on debug logging for our Claude API client, so here is what to expect from it.

```typescript
const client = new Anthropic({ logLevel: "debug" });
```

With that option, the Anthropic TypeScript SDK prints HTTP requests and responses, with headers and most bodies. You will see some authentication-related headers redacted, such as `x-api-key` and `authorization`. Don't take that as a sign that the whole log is clean: sensitive data in a request or response body might still be readable.

Three kinds of body are left out, and their absence doesn't mean something broke:

1. **Files.** Bodies of uploads and downloads aren't logged.
2. **Streams.** A streamed response body is skipped. The one exception is an event that the SDK can't parse.
3. **Retried errors.** When the SDK retries after an error response, the body of that response isn't written.

The opposite surprise comes when you turn logging down. Setting `logLevel: "off"` silences log messages, but deprecation warnings can appear regardless of level. If our code names a deprecated model or uses a deprecated `thinking` setting, the SDK reports it with `console.warn`. Plugging in a custom logger such as pino or winston doesn't redirect those warnings, so look for them on the console.

One request before you build tooling on this output: please don't. Every SDK log message is intended for debugging only, and both wording and format may differ from one release to the next.